The 2026 State of AI Agents Report on claude.com found enterprises the most likely segment to report two shifts in employee time since deploying AI agents. More time on strategic or creative work was reported by 70% of enterprises, 65% of mid-market companies and 57% of startups and SMBs (small and mid-sized businesses). More time on learning new skills was reported by 74% of enterprises, 71% of mid-market companies and 63% of startups and SMBs.